Kenji, a platform engineer, belongs to the infrastructure group and the security group. He should have plugins from both teams' sources and the company-wide ones, but one source appears in two lists pinned differently, and he wonders which version he gets.

In the Enterprise Admin Console for Claude Desktop 3P, this depends on permission policies, the ranked per-group settings. If **Also include the organization’s marketplaces** is selected in his highest-ranked policy that sets **Plugin marketplaces**, the lists stack in order: that policy's marketplaces, then those of each lower-ranked policy that also has the checkbox selected, and finally the organization-wide marketplaces. A lower-ranked policy with the checkbox cleared adds nothing.

A marketplace that is in several of these lists takes its settings from the first one, even when the entries have a different **Ref**. Kenji gets the entry from his highest-ranked list that contains it.